Sofia, a backend developer in Lisbon, started her session on a model whose ID begins with `eu.`. Her administrator later mentions that part of the work ran on a profile with a different prefix. Sofia never switched models, though the session did hand a task to a sub-agent.

Their deployment is Claude Desktop on 3P with Amazon Bedrock, using a credential helper and no `inferenceModels` list. Without that list, a sub-agent that asks for a model by a tier alias, such as `opus`, can change prefix. When the account lists no profile with the session's prefix for that model, the sub-agent uses another profile for the model. An account with no `eu.` profile for the requested model produces exactly what Sofia saw. Setting `inferenceModels` to `eu.` IDs only keeps a sub-agent on a listed ID or the session's own model.